**Q: I track my runs on Android. Can Claude make sense of the numbers and tell me whether anything is medically wrong?**

Claude can help with the first part but not the second. On Android, it can read and analyze health and fitness data from Health Connect, Android's central platform for that data. It can help you understand patterns, track progress toward goals, and visualize trends with native charts.

Claude is not a medical device and cannot provide medical guidance, so always consult a licensed professional about medical questions.

The health features are in beta on Pro, Max and Ultra plans only. They require Android 14 or later and Health Connect, and they are currently limited to users in the US.